**Q: How do I save my setup in the Claude Desktop Code tab so I'm not re-picking the machine and folder every time?**

Create a saved environment, an entry that records where Claude runs:

1. Open the environment selector and select **New environment** at the bottom of its menu. (If the prompt box is in the middle of the window, that option is in the folder menu's **Environments** submenu instead.)
2. In the **Runs on** dropdown, select **Your computer**, **SSH**, or **Cloud**. If the dialog shows tabs, select **Local**, **SSH**, or **Cloud**. SSH also needs a connection and a folder on the remote machine.
3. Select **Create environment** or **Add environment**.

Saved local and SSH environments are part of the Code tab's current layout, so check your layout if they don't appear.